**Entry forms in srt's network `denyWrite` rule**

`denyWrite`, one of the network request rules in Anthropic Sandbox Runtime (srt), accepts either a plain string or an object with `path`, `unless` and `reason`. The srt README shows both forms next to `"tlsTerminate": {}`, with the object blocking pushes outside `my-org`:

```json
"tlsTerminate": {},
"denyWrite": [
  "git.example.com/admin",
  {
    "path": "git.example.com/**/git-receive-pack",
    "unless": ["git.example.com/my-org"],
    "reason": "Push to my-org only"
  }
]
```